After writing a CLAUDE.md instruction file, you may want proof that Claude Code actually picked it up. The evidence is a list headed **Memory files**, and your file should appear in it. To see that list, open a new session first, since CLAUDE.md files are read when a session starts, and then enter the command `/context all`.